**Token counts on Claude Sonnet 5.6**

Claude Sonnet 5.6's tokenizer, which splits text into tokens, is the same one that Claude Sonnet 5.5, Claude Sonnet 5 and Claude Haiku 5.5 use. Total token counts can still differ after a migration, because the API can add a different number of tokens for the system prompt and tools. To see the effect on an application, compare token usage on a few whole Messages API requests.